Stored TRES Finance platform settings can be narrowed down in four ways: by chain or exchange, by wallet, by exact storage key, or by part of a storage key. The corresponding arguments are `platform` (type `Platform`), `internalAccountId` (type `Int`), `settingsId` (type `String`) and `settingsId_Icontains` (type `String`). With the partial filter, the value "ethereum" finds a key such as "ethereum_714128". None of the filters is required, and they can be used together on the `platformSettings` query of the TRES MCP GraphQL API.